**Q: My mom forwarded me a picture of a weird text about a missed package, and it has a link in it. I figured the Norton add-on for Claude only handles emails. Is that right?**

No, it covers more than email. With the Norton plugin for Claude, you can share suspicious emails, texts, messages, images, or links, so both the picture of the text and the link inside it fall within what Norton's listing describes. The listing says that shared items get instant analysis along with clear cyber safety guidance. Norton presents this as help in avoiding phishing, scams, and malicious content before you click, which means you would share the link for analysis ahead of opening it.